An analyst at a venture firm is assembling a portfolio overview. He needs information on the companies, the fund's closes, its deployments and the firm itself, and he asks a teammate whether their Claude setup reaches any of it.

His teammate points to the AngelList plugin for Claude, listed in the Claude marketplace for fund managers. Its tool list has a get tool and a list tool for each of those four subjects. Closes are served by `get_close` and `list_closes`. Companies have `get_company` and `list_companies`. For deployments there are `get_deployment` and `list_deployments`, and for firms, `get_firm` and `list_firms`.

The naming is consistent: singular after get, plural after list. The analyst can map every part of his overview to one of these four pairs.